A prompt that fits a given model's context window on the first-party Claude API faces the same limit when the request goes through an AWS account to Anthropic-managed infrastructure, because the sizes are identical. Teams also typically get a newly launched model on launch day, although same-day availability is the usual pattern and not a promise. Both points describe Claude Platform on AWS.